Expansion of `tool_reference` blocks in the Claude API covers the whole conversation history, not only the latest turn. A `tool_reference` is the pointer that the tool search tool returns for each tool it discovers, and the API replaces it with the full definition before Claude sees it. A tool found early in a conversation therefore remains callable later with no second search. The request must still carry the earlier search blocks unchanged and the tool's definition in `tools`.

```json
{ "type": "tool_reference", "tool_name": "get_weather" }
```